A connection to megascenes.com is one of two things included in a Claude marketplace plugin for restoring old or damaged photos. That connection comes from a component named Megascenes Photo Restoration. Alongside it sits a second component, photo-restoration. Together, these two make up the listed contents of the plugin named Photo Restoration.